Birdwatchers describe a sighting, and a field-guide app is supposed to show the agent's identification underneath. The developer declared a Rust `String` for the reply and found that the reply does not fit into it directly.

An `AgentMessage` event from Claude Managed Agents (beta) does not hold one string. Its `content` is a list of `BetaManagedAgentsAgentMessageContentBlock` values, and the agent's words sit in the `text` field of each `Text` variant. Walk the list and pick those out:

```rust
use anthropic::types::beta::sessions::events::{
    BetaManagedAgentsAgentMessageContentBlock as Block,
    BetaManagedAgentsStreamSessionEvents as Event,
};

if let Event::AgentMessage(message) = event {
    for block in message.content {
        if let Block::Text(block) = block {
            println!("{}", block.text);
        }
    }
}
```

`event` is one item from `stream.try_next().await?` on the session's event stream. The inner `if let` passes over any block that is not `Text`, and the loop handles messages with several blocks.